**Q: Why is `enduser.id` an email address for some of our Claude Desktop users and a plain OS username for others?**

Its value depends on how the user signs in to Claude Desktop on third-party (3P). When the sign-in carries identity claims, as Workforce Identity Federation or Google sign-in on Google Cloud's Agent Platform does, `enduser.id` in the telemetry export is the identity from the provider's claims, normally the email address.

Some credential methods carry no claims, including a static key, a credential helper, an application default credentials file, in-app AWS sign-in, and a named AWS profile. With those, a device managed from the Enterprise Admin Console reports the email address of the user's Claude account. Any other device reports the operating-system login name.